Nadia is building an internal cost tool for a fintech company and wants to group spend-limit rows by the level they apply at. To write her grouping logic, she needs the full list of possible levels.

For `anthropic_effective_spend_limits`, a data source in the Anthropic Terraform provider (public beta), `items.scope` has seven read-only variants: `organization`, `organization_service`, `rbac_group`, `seat_tier`, `usage_tier`, `user` and `workspace`. Some carry an identifier: `user` has `user_id`, the tagged ID of the member the limit applies to, and `workspace` has `workspace_id`, the tagged ID of the workspace. `organization_service` has `service`, `rbac_group` has `rbac_group_id`, and `seat_tier` has `seat_tier`.

Nadia writes one branch for each of the seven variants so that every row lands in a group.